**Using one identity for a whole conversation**

If several workers take turns in one stored conversation, they need to share an identity: the same organization and workspace, plus the same user or service account. Where a workspace key (legacy) began the conversation, that key has to be used throughout. Claude Platform on AWS ties it to the creating IAM role or IAM user, whose credentials must sign each request. These rules apply to message threads in the Claude Messages API (beta, `message-threads-2026-08-12`), where a mismatched sender receives the 404 code `thread_not_found`.